**`result.error` on an errored Message Batch request (Rust)**

`result.error` holds the error for a request that failed in the Claude Message Batches API. The Anthropic Rust SDK exposes it when a result line matches `MessageBatchResult::Errored(result)`. To learn what went wrong, pass a reference to it into `anthropic::ErrorEvent::from` and call `.kind()` on the converted value.

```rust
MessageBatchResult::Errored(result) => {
    eprintln!("[{id}] {:?}", anthropic::ErrorEvent::from(&result.error).kind());
}
```

In this arm, `id` is the line's `custom_id`, naming the request that failed.